Claude Managed Agents endpoints have rate limits that apply to each organization and are separate from the Messages API rate limits. The limit depends on the kind of operation. Create endpoints, such as those for agents, sessions and environments, allow 300 requests per minute. Read endpoints, such as retrieve, list and stream, allow 1,200 requests per minute.